**Will Anthropic review my app?**

The answer depends on how your own organization, as the app's owner, pays for API usage. If you buy prepaid credits, expect Anthropic to review your Linked billing app (Claude Platform OAuth beta) after you publish it, with the Claude Console showing **In review** meanwhile. If Anthropic sends your organization invoices and you purchase no prepaid credits, the review is skipped. That second way of paying is invoiced billing.